Two dates appear in the example trace of `ant --debug beta:agents list`, and they belong to different headers. One is inside `managed-agents-2026-04-01`, the `Anthropic-Beta` value that the `ant` CLI attaches for agents, a beta resource of the Claude API. The other, `2026-10-21`, stands alone as a header value. In that example, the header that carries `2026-10-21` is `Anthropic-Version`.